**Company or organization** is the option to select when creating an organization after opening a vendor's link to Anthropic's Verification Portal. It is for a company that has no Claude organization yet and wants to apply for zero data retention or Enterprise Frontier Safeguards (EFS, in beta). A company that already has an organization signs in to it instead. An individual account can't apply, and the sign-in needs a work email address on the company's domain.